The `/discord:configure` skill in Claude Code's Discord plugin acknowledges that Discord already limits who can reach a bot. It names two gates: the shared-server requirement, under which a person can DM a bot only if they share a server with it, and the Public Bot toggle. The skill says these gates are "not a substitute for locking the allowlist", the plugin's own list of allowed senders.